**`errors.As` returns false on my Claude API error in Go**

*I was under the impression that every error from `client.Messages.New` is an `*anthropic.Error`. Sometimes `err` is non-nil, yet `errors.As(err, &apierr)` comes back false. Is that a bug?*

That behavior is expected. In the Claude API Go SDK, `*anthropic.Error` represents non-2xx HTTP responses from the API. When the unwrap fails, you are holding a transport-level error instead of an API error response. One example is a `*url.Error` that wraps a `*net.OpError`. Handle it in a separate branch:

```go
var apierr *anthropic.Error
if errors.As(err, &apierr) {
    // API error response: branch on apierr.StatusCode
} else {
    // transport-level error (*url.Error wrapping *net.OpError, etc.)
}
```

Read `apierr.StatusCode` only in the first branch, where the match succeeded.